City council minutes arrive as PDFs with names like scan0042.pdf, and the developer of a local news tool has been gluing a label and some background onto the prompt by hand. Readers also want citations. In the Claude Messages API, the `document` content block has fields for all of this. The block references a PDF or plain text file uploaded through the Files API, using a `source` object whose `type` is `file`.

```json
{
  "type": "document",
  "source": {
    "type": "file",
    "file_id": "file_011CNha8iCJcU1wXNR6q4V8w"
  },
  "title": "March council minutes",
  "context": "Regular meeting covering the parks budget",
  "citations": { "enabled": true }
}
```

Three of these fields are optional. `title` gives the document a title, `context` supplies context about it, and `citations` set to `{"enabled": true}` enables citations. The developer can include any of the three or leave them all out, in which case the block holds just `type` and `source`.